A saved availability table tells the developer of a gardening-advice app that one speed feature is not offered where her Claude API workload runs. She is about to strike it from her test list.

In a measured latency search, the list of levers (changes that may cut latency) starts wide. It includes every lever that fits the workload's shape, any lever someone specifically asked for, and any newer lever. Excluded levers get a line each, with the reason beside them.

"Not available" is a reason that needs confirming on the lever's current documentation page, never from a cached availability table alone. A skip is the one decision the eval never gets to correct, since a lever left out is never run. The developer fetches the feature's page first, and marks the lever as out only if that page confirms it is unavailable.